**I've always treated "archive" as a safe way to hide things. If I archive a Cowork project, everything is kept, right? And what about my files?**

Your files are safe, but the project's settings may not be. Archiving a Cowork project takes it off your list and deletes its metadata: the name, instructions, links and memory. The exception is an organization that deploys Claude Desktop with its own model provider, where archiving keeps those four things. The local folders that you attached aren't touched, and your files remain exactly where they are on disk. To archive, open the project's menu in the sidebar and choose **Archive**. Outside that kind of deployment, copy any instructions or links you want to reuse before you do it.